**Beta headers and the Managed Agents API: a textbook passage**

Some capabilities of the Claude API reach developers before they join the standard API. The mechanism for this early access is the *beta header*, which opens up experimental features and new model capabilities while they are still outside the standard API.

Self-hosted workers are one such feature. A worker is a process on your own host that claims work items from a queue and gets Claude Managed Agents sessions run, either in its own process or in a sandbox launched for each session. Prebuilt workers come with the `ant` CLI and with the Python, TypeScript and Go SDKs. The API behind them is the Managed Agents API, which is itself in beta, and the header it requires is `managed-agents-2026-04-01`. Requests that use prebuilt self-hosted workers need that value.

In the Python SDK, the worker calls are reached through `client.beta`. This fragment builds a client from the environment key and creates a worker with `/workspace` as its working directory:

```python
import os
import anthropic

environment_key = os.environ["ANTHROPIC_ENVIRONMENT_KEY"]
client = anthropic.AsyncAnthropic(
    auth_token=environment_key,
)
worker = client.beta.environments.work.worker(workdir="/workspace")
```

The `/workspace` directory has to exist on the host before the worker starts, and the worker's user must be able to write to it.

Beta status here belongs to the feature and does not vary with the model. The Managed Agents API lists all models as supported, and prebuilt self-hosted workers are in beta on each of them. An agent that uses `claude-haiku-5-5` and an agent that uses `claude-opus-5-6` therefore work with a feature at the same stage, and both need `managed-agents-2026-04-01`.